**Question: Our nightly job classifies support tickets with Claude, and finance wants the bill down. Is there a cheaper way to call the API, and is the discount only on output tokens?**

Send that job through the Message Batches API, at `POST /v1/messages/batches`. It accepts Messages API requests, processes them asynchronously, and charges 50% of standard prices. The discount is not limited to output tokens, because the 50% cost reduction applies to all token usage in the batch.

The trade-off is timing. Asynchronous processing means that you submit the requests now and collect the answers later, in a separate step. A nightly classification run suits that pattern well, since no user is waiting on a live reply.